**We do cybersecurity and CRM work. A component called "creative-and-digital-proposals" is really just for designers, right?**

No, its scope is wider than the name may suggest. The `creative-and-digital-proposals` component belongs to the Proposal & eSign Proposals plugin that Automations.app offers in the Claude marketplace. The listing describes it as writing client proposals for "design, UX, web builds, IT, cybersecurity, CRM, software, and other digital services." Both of your service lines, cybersecurity and CRM, are named there explicitly. Design and UX work are covered, but IT, web builds and software sit in the same list, and the closing phrase "other digital services" leaves room for digital work that the description doesn't name individually.